The Elastic Cloud Serverless plugin for Claude lists seven tools under the `platform_workflows_` prefix. In the order shown on its Claude marketplace page, they are `platform_workflows_get_connectors`, `platform_workflows_get_examples`, `platform_workflows_get_step_definitions`, `platform_workflows_get_trigger_definitions`, `platform_workflows_get_workflow`, `platform_workflows_validate_workflow` and `platform_workflows_workflow_execute_step`. They make up the smaller of the plugin's two naming groups, since the remaining 14 tools start with `platform_core_`.